The prefix hash in Claude API prompt caching identifies a cache entry, and it is cumulative. It covers every block from the beginning of the prompt up to and including the breakpoint, the block marked with `cache_control`. An edit to the breakpoint block itself, or to any block ahead of it, therefore yields a different hash at that breakpoint on the next request.